**Setting up project tags in Claude Enterprise**

Project tags in Claude Enterprise, a beta feature for grouping project spend by codes such as a charge code, are set up in two steps with different roles. First, an Owner creates the tag in Organization settings. After that, anyone who can edit a project sets the tag's value for that project. Anthropic described this division of roles in its November 6, 2026 changelog entry.